**I want something that runs inside the Zoom client itself. I figured that's its own separate Marketplace app type, right?**

It isn't a separate type. Apps that run inside the Zoom client are called Zoom Apps, and they are a feature that a General App can include. The App Types reference in the partner-built Zoom plugin for Claude counts three Zoom Marketplace app types, namely General App, Server-to-Server OAuth and Webhook Only, and places Zoom Apps under the first. Its decision guide gives the combination for building an in-client app as "General App + Zoom Apps", so a General App is the type you need.